**We mint a new credential per request, and running Claude Desktop apps never update**

*Our bootstrap server generates a fresh credential on every call. Since then, config edits don't reach open apps and nobody gets a restart prompt. Related?*

Very likely. A running Claude Desktop app waits for two background re-checks in a row to return identical values before it acts on a change. A server that answers differently each time never meets that condition, so the app applies none of the changes until it relaunches, and it shows no restart prompt. To confirm, look in the desktop `main.log` for this line:

```
served configuration changed again before it was confirmed
```

Have the server return the same values across consecutive requests. `expiresAt` can still vary, because a response that differs only in that field counts as unchanged.